# Configuration review: SSH client settings proposed for Claude Desktop on Windows

The change request has three items about SSH remote sessions. Claude Desktop connects with an OpenSSH client or its built-in SSH client, `sshTransport` chooses between them, and `sshClientPath` names a specific client program.

**Item 1: return `sshTransport` as `builtin` from the bootstrap server to all devices until the firewall allows `ssh.exe`.**
The workaround is right but the scope is too wide. Apply `builtin` to Windows devices only, because a bootstrap server's values also reach the macOS and Linux devices that it serves. Tell users that the session's terminal stays blocked anyway, as it runs `ssh.exe` whichever client connects. Note too that the built-in client checks host keys against the user's `known_hosts` file alone. It doesn't read the system-wide file or a `RevokedHostKeys` file, so hosts must move to the OpenSSH client to get `ssh`'s own check.

**Item 2: point `sshClientPath` at a non-Microsoft `ssh.exe` under Program Files and leave `sshTransport` unset.**
This won't make that program connect. With `sshTransport` unset or `auto`, a path that names anything other than Microsoft OpenSSH 9.4 or later, and that doesn't start with `%LOCALAPPDATA%\`, leads to the built-in client. The app still runs the named program for two jobs: reading the user's SSH configuration and running the session's terminal. A client that isn't Microsoft's needs `sshTransport` set to `system-openssh`.

**Item 3: after the firewall fix, return `system-openssh` from the bootstrap server only.**
Add the same value to the registry. At launch the bootstrap configuration may not have loaded yet, and the registry value makes `system-openssh` apply during that time.